**Q: My API access covers a single Claude model. What happens if I run the eval-audit-and-sweep skill's sweep anyway?**

Claude should warn you before it launches. The eval-audit-and-sweep skill in anthropics/cwc-workshops includes an access check, in which you deselect any model you don't have API access to. If fewer than two models survive that check, the skill tells Claude to say so before starting the sweep of models and inference parameters. The reason is that the result will only rank parameter settings within one model. It cannot answer "which model," since the grid contains no second model to compare against.